**Opaque, shallow, costly or silent**

Users stare at a long-running agent with no idea what it is doing. A developer cannot see how Claude reached a conclusion. Everyday requests are billed for reasoning they did not need, or a difficult question gets only a surface-level reply. These complaints look unrelated, yet in an app built on the Claude API each one is a cue to adjust the same feature: thinking, the work Claude does on a problem before it writes the answer.